**Arranging the files of a Claude Code plugin**

When laying out a Claude Code plugin, put the component directories, including `skills/`, `commands/` and `hooks/`, directly in the plugin's top-level directory, known as the plugin root. The same placement applies to all of the plugin's remaining files, with one exception. That exception is the manifest, which describes the plugin and is stored one level down, in a directory named `.claude-plugin/`, under the filename `plugin.json`. For a plugin in `./my-plugin`, skills belong in `./my-plugin/skills/` and the manifest in `./my-plugin/.claude-plugin/plugin.json`.